Confirming an address before shipping, checking a delivery status, buying the right label and rate-shopping a parcel (comparing what carriers charge to send it) can each be requested of Claude in ordinary words. Those four tasks are the sample requests in a Claude marketplace listing that presents plain language as the way to use its plugin. The plugin in question is Shippo.